A logistics company's platform team controls its own encryption key and wants to know which parts of its alert receiver settings that key covers. The team gets alerts through organization webhooks, a Claude API beta (header `webhooks-2026-10-07`) in which Anthropic sends events about an organization to URLs registered under `/v1/organizations/webhooks`.

The answer depends on the organization's default workspace, because Anthropic stores every organization webhook endpoint there. If the default workspace uses a customer-managed encryption key, Anthropic encrypts three values of an endpoint with it: `name`, `description`, and the signing secret that the receiver uses to verify deliveries. Other fields, such as `url`, aren't encrypted with the customer's key.

So the team first checks whether its default workspace uses the key. If it does, the team can list those three values as covered once a qualifying request has encrypted them, and leave `url` off the list.